**How to trace a managed credential through agent proxy rules**

Agent proxy rules can attach a managed credential to the outbound session requests they allow. The Claude Compliance API's activity list, `GET /v1/compliance/activities`, shows which rules were created with a given credential and which were removed because of it.

**Step 1: find rules created with the credential.** Collect `ccr_agent_proxy_rule_created` activities and compare `injected_credential_id` with the credential's ID, which looks like "apc_01HX...". Rules that add no credential leave the field unset.

**Step 2: see what else those rules change.** Created and updated rule activities both have `mutation_kinds`, listing each kind of change to allowed requests a single time. Besides "inject_credential", it may contain "route_to", "set_header", "strip_header" or "unspecified".

**Step 3: find rules removed along with the credential.** A `ccr_agent_proxy_rule_deleted` activity marks a rule's deletion and gives its `rule_id` and former `profile_id`. Its optional `cascade_trigger_credential_id` is set when a DeleteAgentProxyCredential call cascaded to a rule that referenced the credential through inject_credential.

In Python, with activities already loaded as dictionaries:

```python
def trace(activities, credential_id):
    created = [a["rule_id"] for a in activities
               if a.get("type") == "ccr_agent_proxy_rule_created"
               and a.get("injected_credential_id") == credential_id]
    cascaded = [(a["rule_id"], a["profile_id"]) for a in activities
                if a.get("type") == "ccr_agent_proxy_rule_deleted"
                and a.get("cascade_trigger_credential_id") == credential_id]
    return created, cascaded
```

**Step 4: account for profile deletions.** A rule removed because its whole profile was deleted has `deleted_with_profile` set to true instead. The two cause fields are never both set, so such a rule will not show up in `cascaded`. Match it to the `created` list by `rule_id`.